**Q: Am I right that lead-triage caps its suggestions at the end, and won't pitch something I've already turned down?**

Right on both counts. In Anthropic's Small Business plugin, the lead-triage skill has Claude close with the most relevant next step, usually "call list" (`/call-list`). Up to two others may be added when they fit: "write this outreach" (`outreach-composer`) or "update the CRM" (`crm-autopilot`).

The skill sets two limits on this closing offer. Claude is never to offer more than three next steps in total, and never to re-offer something the owner already declined in that session. An owner who said no to "update the CRM" earlier in the session, for example, should not see it suggested again at the end.